A newsroom's admin dashboard saves the ID of each Slack channel where Claude works. Months later a saved ID begins returning `404`, and the cleanup job deletes such rows automatically.

That deletion needs a check first. In the Claude Tag API, a beta limited to Claude Enterprise organizations, a `404` on a stored channel or workspace ID means the resource was either removed or given another ID. The dashboard should look up the current value. A workspace can be found in the list of workspaces, and a channel can be found by Slack's own IDs.

The job should also watch whether listing workspaces succeeds. If that request fails as well, the saved ID might be perfectly valid and the trouble may lie elsewhere. In that case the dashboard keeps the row, and the developer fixes the listing error first.